Priya manages desktop software for a logistics company. Months ago she set `coworkTabEnabled` to `false`, yet after an update employees can hand Claude longer jobs from the home screen, and she suspects a typo in her configuration.

There is no typo. Claude Desktop on third-party platforms (3P) ignores `chatTabEnabled`, `chatAdvancedFileAnalysisEnabled`, and `coworkTabEnabled` once the configuration sets `desktopHome`, whether to `standard` or to `off`. It also ignores them while Unified Claude, the single **Claude** tab for chats and agentic tasks, is on by default, as it is in current versions.

To turn the Claude tab off, Priya sets `desktopHome` to `off`. If she runs a bootstrap server, the key belongs in the bootstrap response, because the app ignores `desktopHome` in the MDM profile once it gets that response. Her other settings still apply, including `isClaudeCodeForDesktopEnabled`, which controls Code.